A shorter answer, a reworded answer and a longer answer could all count as correct when Claude 3.5 Sonnet scored responses from a RAG (retrieval augmented generation) pipeline built on Claude 3 Haiku. One response said "request body" where the reference said "request" and still passed, because the meaning was unchanged. What mattered was that nothing conflicted with the reference, known as the Correct Answer, and that no critical detail was absent. This grading on substance appears in the recorded end-to-end evaluation of the Claude Cookbook RAG guide dated July 2, 2024.